Reading a struct definition late at night, the author of a chess-training tool finds fields that can't all belong to one object. She wonders whether the type was generated by mistake.

It is a response union, a value that can be one of several variants. The Anthropic Go SDK represents such a Claude API value as one flattened struct containing every possible field from each object variant. An illustrative version:

```go
type AnimalUnion struct {
	// From variants [Dog], [Cat]
	Owner Person `json:"owner"`
	// From variant [Dog]
	DogBreed string `json:"dog_breed"`
	// From variant [Cat]
	CatBreed string `json:"cat_breed"`

	JSON struct {
		Owner respjson.Field
		// ...
	} `json:"-"`
}
```

`Owner` is shared, while each breed field comes from a single variant, and the union has its own `JSON` metadata. When a union also contains primitive values, they sit alongside these properties as fields prefixed with `Of` and tagged `json:"...,inline"`.